**exact string for the browser tool type? writing the `tools` array now**

The string is `browser_toolset_20260801`. Put it in `type` and add no `name`, so the entry has that one field. In the Python SDK, a Messages API request with Claude's browser use tool looks like this:

```python
client = anthropic.Anthropic()

response = client.messages.create(
    model="claude-opus-5-6",
    max_tokens=2048,
    tools=[{"type": "browser_toolset_20260801"}],
    messages=[
        {
            "role": "user",
            "content": "Open example.com/docs and list the links on the page.",
        }
    ],
)
```

Names show up later, in the response. The entry declares a toolset, a bundle of member tools such as `navigate` and `read_page`, and each `tool_use` block Claude returns names the member it wants. Your own application runs those calls in its browser.